**Do web fetch changes show up under the web search update?**

*I figured web fetch was bundled into `web_search_api_settings` in the compliance feed, so I only handle that type. Was that a mistake?*

It was, because the web fetch API setting has its own update type. When an organization's web fetch API setting changes, Anthropic's Compliance API (`GET /v1/compliance/activities`) reports an entry of type `web_fetch_api_settings` in the `updates` array of a `ClaudeOrganizationSettingsUpdated` activity. The type `web_search_api_settings` is the entry for a change to the web search API setting.

For `web_fetch_api_settings`, both `current_value` (after the change) and `previous_value` (before it) are objects, not plain booleans. Each is optional and can be null. Add a handler for this second type so that your code picks up changes to both settings.